**Briefing: questions about AI Agents for GoHighLevel**

AI Agents for GoHighLevel is a MakeBox plugin in the Claude plugin marketplace. These questions and answers cover its connection, its plan and the two skills that show a user what is available.

**What does the plugin connect to?**
It includes a connector called Makebox Ghl, and that connector reaches `mcp.makebox.ai`.

**Does each MakeBox plugin for GoHighLevel need its own plan?**
The plugin's listing says that a single MakeBox plan covers all the tools and all MakeBox plugins for GoHighLevel.

**How can a user find out which AI agents exist in GoHighLevel?**
The `show-ai-agents` skill produces the list. It takes in Conversation AI chat and SMS bots, Voice AI phone agents and Agent Studio agents. For each one it gives a plain-words explanation of what the agent does and says whether it answers customers now.

**How can a user see what MakeBox can do beyond AI agents?**
That is the role of `more-gohighlevel-tools`, which shows everything MakeBox can do in the other parts of GoHighLevel. It can also read or change any of those parts, and it is intended for requests that no other installed skill fits.

**How do those two skills differ?**
One surveys the agents, and the other covers everything in GoHighLevel apart from the agents.